# Change review: storage cleanup for EFS customer-owned buckets

An infrastructure change proposes several edits to buckets that serve as customer-owned storage for Enterprise Frontier Safeguards (EFS, in beta), where Anthropic writes Sealed Safety Data to a bucket the organization owns. The reviewer's comments follow.

**Add a lifecycle rule that archives older objects in the Amazon S3 bucket.** Rejected. A new rule that expires or archives objects makes the bucket fail both **Test setup** and the check that Anthropic runs once a day. The one supported way to change this bucket's lifecycle rules is to set `ReviewExpiryDays`.

**Turn on S3 Object Lock.** Rejected, since it causes the same two failures.

**Drop `NobodyHardDeletesSlabVersions` from the bucket policy.** Rejected. This statement denies `s3:DeleteObjectVersion` under `slab/` to all people and roles, Anthropic's among them. With it in place and versioning on, nothing except the lifecycle rules can permanently delete a `slab/` version. Anthropic's roles can't edit the bucket policy, versioning or lifecycle rules, but this change would remove the statement from our side.

**Run a script that purges leftover objects from the S3 bucket.** Rejected. A workspace is using this bucket, so the objects Anthropic writes have to stay untouched, and that covers the leftovers. If we can't keep them, the next step is to contact the Anthropic account team. The exception is when the storage destination is being deleted, which this change doesn't do.

**Adjust the lifecycle rules on the Google Cloud Storage bucket.** Rejected. In a Google Cloud Storage bucket, the bucket's own lifecycle rules delete each object of Sealed Safety Data after it is 28 days old. Those rules are to be left unchanged.